Interrupt first, then start a new session: that sequence applies when a running Claude Managed Agents session (beta, header `managed-agents-2026-04-01`) hits a refusal of async tools from the Messages API. The interrupt ends the agent's open scripts. What the replacement looks like depends on the cause. A refusal for the organization calls for a session without async tools, while a refusal for the thread's model also permits one with a supported model. The stream reports this failure as `model_request_failed_error`.